Claude Code's sec-default mod runs outside the worker, so it still answers `tool.list` (the event that sets the session's tool pool) when a person's hook crashes the worker or overruns its budget; that hook is skipped. Such a hook can delay the answer, however. A turn waits 10 seconds for a raise of the event and then goes on with the answer that stood. Before the first answer lands, an organization's removals through sec-default therefore do not stand on that turn. A person's plugin can cause this delay at each raise.